# Code Review: Porting a Session Update to Claude Platform on AWS

A teammate moved a Managed Agents Update Session (beta) call from `api.anthropic.com` to Claude Platform on AWS and submitted this version:

```bash
curl https://aws-external-anthropic.$AWS_REGION.api.aws/v1/sessions/$SESSION_ID \
    -H 'Content-Type: application/json' \
    -H 'anthropic-version: 2026-10-21' \
    -H 'anthropic-beta: managed-agents-2026-04-01' \
    -H "Authorization: Bearer $ANTHROPIC_API_KEY" \
    -d '{"title": "Order #1234 inquiry"}'
```

**Approved as written.** The URL is right for AWS: the hostname holds the region between `aws-external-anthropic` and `api.aws`, and the path is `/v1/sessions/$SESSION_ID`.

**Change requested: authentication.** The Bearer line is left over from the direct API call. Anthropic's AWS example signs the request with SigV4 (AWS Signature Version 4) instead, using curl's `--aws-sigv4` flag together with `--user` for the access key ID and secret.

**Change requested: session token.** The AWS session token is absent. It belongs in an `x-amz-security-token` header.

**Change requested: workspace.** Nothing identifies the workspace. Add `anthropic-workspace-id` with the value of `$ANTHROPIC_AWS_WORKSPACE_ID`.

The revised command:

```bash
curl https://aws-external-anthropic.$AWS_REGION.api.aws/v1/sessions/$SESSION_ID \
    -H 'Content-Type: application/json' \
    -H 'anthropic-version: 2026-10-21' \
    -H 'anthropic-beta: managed-agents-2026-04-01' \
    --aws-sigv4 "aws:amz:$AWS_REGION:aws-external-anthropic" \
    --user "$AWS_ACCESS_KEY_ID:$AWS_SECRET_ACCESS_KEY" \
    -H "x-amz-security-token: $AWS_SESSION_TOKEN" \
    -H "anthropic-workspace-id: $ANTHROPIC_AWS_WORKSPACE_ID" \
    -d '{"title": "Order #1234 inquiry"}'
```

One header came out and four lines went in. The URL, the three shared headers and the body did not change.